To troubleshoot `model is not supported` on Amazon Bedrock, work through two possible causes. The error comes from saving an agent on a self-hosted Claude Managed Agents server with `inference.provider` set to `bedrock` when the server hasn't found the model. First, the server may be unable to read the model list, so check the list permissions and `inference.list_models`. Second, Bedrock may list the model under another ID, in which case you map the model ID.